Mapping how a company really runs, ranking the things that slow it down, and planning, valuing and rolling out improvements: these are the jobs that one Claude marketplace plugin claims for itself. Its listing presents it as a Forward Deployed Engineer that works inside the user's own Claude or Codex. The plugin is named FDE App, and its page is claude.com/marketplace/plugins/ai-operations-consultant.